Server-side fallback, a beta feature of the Claude API that retries a refused request on another model in the same call, can change models in the middle of a streamed response. The second model may take over after some text has already been delivered. An application that displays a model label, or records in its logs which model wrote a response, therefore has to watch the stream for this handover.